**Phishing-resistant sign-in from the start of access**

A virtual desktop or enclave used to satisfy Anthropic's Cyber Verification Program requirements needs phishing-resistant MFA at one access level as soon as access begins. So do AWS, Google Cloud, or Azure identities able to call the model, administrative access to whatever issues or stores model credentials, approved users' accounts at the customer's identity provider, and accounts that sign in to the granted workspace or hold its credentials. Passkeys, FIDO2/WebAuthn security keys, and smartcard/PIV qualify, and email magic links must be switched off. This is the MFA requirement for Red Team Access.